**I mainly care about thyroid and hormones. Am I right that Function's lab tests include those and aren't only about the heart?**

You're right. Function Health's listing on the Claude marketplace names both thyroid and hormones among the areas that Function's lab tests cover, and the heart is just one item of several. The listing's sentence reads: "Test your heart, hormones, thyroid, liver, kidneys, toxins, nutrients, inflammation, autoimmunity, immunity and more." That is ten named areas, mixing organs such as the liver and kidneys with categories such as toxins, nutrients and inflammation. Autoimmunity and immunity appear as separate items. Because the sentence ends with "and more," Function Health presents these ten as a partial list of what its lab tests cover.